# Design note: what the HTTP gate on a mixed-auth MCP server depends on

Mixed auth, or lazy authentication, lets Claude use a connector's public tools before sign-in. It rests on a gate in the MCP server's HTTP handler. This note covers a TypeScript Express server using `@modelcontextprotocol/sdk` over Streamable HTTP.

**Contract.** For a `tools/call` to a protected tool lacking a valid bearer token, the gate answers HTTP `401` with a `WWW-Authenticate: Bearer` header. The header's `resource_metadata` parameter points at the server's protected resource metadata document, and a `scope` parameter may be added. The handler then returns without calling the MCP SDK. Stateful Streamable HTTP sessions don't relax this: the check still precedes `transport.handleRequest`.

**A parsed body.** The gate reads `req.body`, so `express.json()` is mounted on `/mcp` before the handler, and unparsed requests are refused:

```ts
if (req.body === undefined) {
  res.sendStatus(415);
  return;
}
```

**Correct classification.** The JSON-RPC body may be one message or an array. Anthropic's example server normalizes it first:

```ts
const messages = Array.isArray(body) ? body : [body];
```

Its `callsProtectedTool(body)` function then returns `true` if any message has `method === "tools/call"` and a string `params.name` found in `PROTECTED_TOOLS`, the set of tool names that need the user's account.

**Real token verification.** The example's `isTokenValid()` is only a stub. A production server has two options. One is RFC 7662 token introspection against its identity provider. The other is validating the JWT: its signature, its `exp`, an `iss` matching the authorization server, and an `aud` equal to the `resource` value advertised in the protected resource metadata. A token that fails should yield `false` rather than an exception, because a thrown error makes the example answer `500`, even for public tools, and Claude starts sign-in only on a `401`.